Developers on Google Cloud can get document-grounded answers with supporting passages from either variant of Claude Models on Google Cloud, Anthropic managed or Google managed. On the Amazon side, the options are Claude Platform on AWS, Amazon Bedrock and Amazon Bedrock (bedrock-runtime). Microsoft Foundry and the Claude API itself complete the list. The capability is citations, and it has stable status in all of these places. It is ZDR (zero data retention) eligible, with the caveat that Covered Models carry restrictions.